Rafael maintains a help-desk tool for a city library system. When a librarian reports that every checkout terminal is down, the tool should open an incident marked P1, and he is unsure what value to send for that.

In the PagerDuty REST API, an incident points to a priority by ID. The pagerduty-api skill in Anthropic's claude-tag-plugins repository says that `GET /priorities` returns the account's priority levels (P1–P5), and that the returned `id` is what goes into an incident's priority reference. Rafael fetches the list, finds P1, and uses its `id` in the incident body:

```json
"priority":{"id":"<id from GET /priorities>","type":"priority_reference"}
```

Tags are a separate kind of label. Account-wide tags are at `GET/POST /tags`, and `GET /{entity_type}/{id}/tags` lists the tags on a user, team or escalation policy.